Text fragments are arriving for a grant-proposal helper built on Claude Managed Agents, and its developer appends them all to a single string. He wants to know which message and which part of it each piece belongs to.

With event deltas enabled (beta, header `managed-agents-2026-04-01`), a previewed `agent.message` begins with an `event_start` and continues with `event_delta` events that carry incremental text:

```json
{
  "type": "event_delta",
  "event_id": "sevt_01abc...",
  "delta": {
    "type": "content_delta",
    "index": 0,
    "content": {
      "type": "text",
      "text": "Here is the summary"
    }
  }
}
```

Two fields place the fragment. `event_id` names the event being extended, and `delta.index` names the content block being extended. He should append `delta.content.text` to an entry keyed by both values. The result is a best-effort preview, and the buffered `agent.message` replaces it.